The head of a small design studio wants her Claude agent in Notion to follow the studio's own way of writing client proposals. The ready-made abilities for slides, PDFs and docs are a start, but she wants to know whether she is limited to what came preinstalled.

She has two further routes, according to Notion product manager Eric Liu. Notion has a whole marketplace of skills, where a skill captures how an agent should do something. Notion also lets users bring in their own skills for their own Claude agent. So she can look through the marketplace for a fit, or add a skill that reflects her studio's approach. Both sit alongside Claude's publicly available skills for PowerPoints, PDFs and docs, which Notion preloaded for External Agents, its feature built on Claude Managed Agents.